Both web tools are switched on, yet an agent that tracks garden-supply prices at four known shops gets back no pages and no search results. The developer created its Claude Managed Agents environment with the TypeScript SDK's `client.beta.environments.create`, using this setting:

```typescript
networking: { type: "limited", allow_package_managers: true, allow_mcp_servers: true }
```

The cause is that no hosts are listed. Under `limited` networking, `web_search` and `web_fetch` reach only the hosts in `allowed_hosts`, and with none listed they return no page or search result. Setting the tools to `enabled: true` on the agent is therefore only half of the setup.

The fix is to list the sites that the job reads, here the four shops, in `allowed_hosts`. A listed host is also open to the sandbox, so each entry grants more than access for the two web tools.